While prototyping a browser-based slide outliner, a developer gets a 401 from the Claude API and wants to know which setting to ask the organization's admin about. The message starts with `CORS requests are not allowed for this Organization`, meaning that the request carries a browser-added `Origin` header and an organization or workspace setting blocks direct browser requests.

The rest of the message narrows the cause, because it has two possible endings:

- `because of custom retention settings` appears only for data retention arrangements, such as zero data retention (ZDR).
- `because of its settings` appears for every other setting that blocks browser requests.

If the outliner's error ends in `because of its settings`, the block comes from something other than a retention arrangement. The remedy is the same for both endings. Altering the browser request won't help, so the call must be sent from the developer's own back end.